**Q: How do I downgrade a GitHub repo from write to read-only on a Claude Tag Bundle?**

Send both lists to Update Bundle Repositories, `POST /v1/organizations/claude_tag/bundles/{bundle_id}/repositories`, with the repository taken out of the write-access list and placed in the read-only list. Moving a repository from one list to the other requires both lists.

In the Claude Tag beta API, a Bundle is a set of grants attached to Slack channels or workspaces, and this endpoint replaces the GitHub repositories it grants Claude. A list you leave out is unchanged, and null or an empty list clears that list. Any entry that a list does not already hold must be available to the organization. Some Bundles are managed in claude.ai, and updating one of those returns 400.